Only one secret is visible in the source of a Go fishing-report summarizer, yet after upgrading the SDK every Claude request fails as though two had been supplied. A factory function starts from the library's standard settings, appends the key, and hands the whole list to the client constructor.

The standard settings are the hidden second secret. In the Go SDK v2 (Claude API version `2026-10-21`), `anthropic.NewClient` already applies `anthropic.DefaultClientOptions()`. If you pass that function's result as well, the credential it finds in the environment, such as `ANTHROPIC_API_KEY`, counts as one you passed. Together with another credential option like `option.WithAPIKey`, that makes two, which is an error. `NewClient` returns no error, so it surfaces on every request.

Remove the `DefaultClientOptions()` call and pass only your own options:

```go
client := anthropic.NewClient(option.WithAPIKey(apiKey))
```

The environment's credential is then not read.